The Denodo MCP Connector's OAuth Authorization Code flow is the third of its three authentication modes. When it is used, a browser window opens so that the user can log in. From then on the connector handles token refresh silently. This mode uses PKCE for public clients. The connector itself links Claude Desktop to a running Denodo MCP Server.